When a therapy project depends on knowing which toxins cause the effects, one remedy is to make finding the toxin's identity the study's outcome, so that there is more than one way to succeed. Two further steps help: testing several toxin candidates on a parallel track, and concentrating on the known leads IS and PCS instead of searching for new toxins. All three measures come from the chronic kidney disease bacterial therapy example, on uremic toxins, in the risk assessment skill (Skill 2) of Anthropic's bio-research plugin.